**Bringing your own certificates to a Claude Enterprise MCP tunnel**

*My team already issues certificates internally and we'd like to use those for the tunnel. Do I still ask our Owner for a setup token, and what can take the tunnel down later?*

Skip the setup token. When you use your own certificates in place of ones that the tunnel stack's setup component creates, you don't need one. The upkeep also differs, and the 90-day server certificate and 5-year CA lifetimes describe certificates from the setup component. As for outages, three credentials cause requests to fail when they expire: the connect token (which lets a tunnel client connect and receive requests), the server certificate (which identifies your proxy to Anthropic), and the certificate authority, or CA (which signs the server certificate). Track the expiry date of each.